**My understanding is that destroying key material is milder than deleting the whole key, since the key entry still exists in the KMS. True for the key Claude uses?**

That distinction doesn't help you here. For a customer-managed encryption key (CMEK) used with Claude, three actions in your key management service (KMS) have the same result: deleting the key, scheduling it for deletion, and destroying its key material. In each case Anthropic can't recover the data the key protects, and Anthropic can't undo the action, because it keeps no copy of your key. When you want something reversible, disable the key or revoke Anthropic's access. Those can be reversed later, although failed requests aren't retried and retention periods keep running.